`pin_ptr<Byte>` holds a managed byte array in place so that the garbage collector can't move it while native code uses it. The Zoom plugin's Windows Video SDK guide applies it in C++/CLI after returning early for a null or empty `array<Byte>^`: it pins `&data[0]` and passes the resulting pointer to native code together with `data->Length`. Unpinning happens automatically when the `pin_ptr` goes out of scope.

```cpp
void SendData(array<Byte>^ data) {
    if (data == nullptr || data->Length == 0) return;

    pin_ptr<Byte> pinned = &data[0];
    unsigned char* nativePtr = pinned;

    m_pNative->sendData(nativePtr, data->Length);
}
```